**`org_deletion_requested` and `org_deleted_via_bulk`**

`org_deletion_requested` and `org_deleted_via_bulk` are two activity types about organization deletion in Anthropic's Compliance API feed, available at `GET /v1/compliance/activities`. The first, the `OrgDeletionRequested` object, records that deletion of the organization was requested. The second, the `OrgDeletedViaBulk` object, records that the organization was deleted via a bulk operation. Neither adds fields beyond `type`, `actor`, `id`, `created_at`, `organization_id` and `organization_uuid`.